One credential of a Claude Enterprise MCP tunnel lasts only 1 or 7 days and plays no part in keeping an installed tunnel running. Its purpose is to authorize the tunnel stack's setup component to manage the tunnel's certificate authorities (CAs), which means adding them, viewing them, and revoking them. When setup is complete, an Owner revokes it, and teams using their own certificates skip it entirely. This credential is called the setup token.